A contract that exists as a file, sits at a URL or is simply pasted in as text can be checked clause by clause against an organization's configured negotiation playbook. Before the review, the user is asked which side of the deal they are on, what the deadline is and which areas to focus on. Anthropic's Legal Productivity Plugin handles this through the following command:

```
/review-contract
```